The policy-monitor skill in the privacy-legal plugin of Anthropic's claude-for-legal repository sets the scope of a sweep by reading the **Last policy sweep** date under `## Outputs` in its config. It scans files in the outputs folder dated after that date. With no date recorded, it scans every file and notes "First sweep — scanning all outputs." With an empty folder or no new files, it reports that there are no new outputs since the last sweep date. After finishing, it sets **Last policy sweep** to today's date in this file:

```
~/.claude/plugins/config/claude-for-legal/privacy-legal/CLAUDE.md
```